**Q:** What usually makes code slow in the first place?

**A:** Five common causes appear in Anthropic's October 6, 2025 article "Optimize code performance quickly":

- Algorithmic bottlenecks, such as O(n²) complexity from nested loops, where the work grows with the square of the input size.
- N+1 database query problems, which arise when database calls are made inside loops.
- Inefficient database queries that don't use indexes properly.
- A lack of caching for repeated operations.
- Redundant data processing.

Two of these can appear in one function. The article's example of a slow dashboard function has a nested loop with a database call inside the inner loop.